Resuming a local session transcript export more than 24 hours after its first page fails on `GET /v1/compliance/apps/sessions/local/{session_id}/messages` in the Claude Platform Compliance API. The clock counts from when the walk, one pass through the pages, began. Starting again without `page` is the fix, with a caveat: the fresh walk reflects the retention boundary at its own start, and messages that passed out of the retention period in between will be missing. The 400 error that signals this begins `The page cursor has expired.`